Halfway through a lesson, a marketing copywriter learning to prompt Claude has a question that the text doesn't settle: what happens if he rewords the sample, or cuts a sentence from it? He wants somewhere to try variations.

In the Bedrock Edition of Anthropic's Prompt Engineering Interactive Tutorial, part of the anthropics/courses repository on GitHub, that place is the "Example Playground." Every lesson has one, and it sits at the bottom. Learners are free to experiment there with the examples from that lesson and see for themselves how changing a prompt can change Claude's responses.

The copywriter scrolls to the end of the lesson, finds the Example Playground, alters the wording of one of the lesson's examples, and compares the response with what the original prompt produced. The same area is available at the bottom of each later lesson.